A document control clerk is asked why an approved finding against a vendor has stalled. Everything is filled in except which version of the drawing the part was made to, and she has seen that left blank in other records without trouble.

In the claude-for-manufacturing plugin's supplier-caused flag contract, `part_revision` is nullable elsewhere but required for sourcing. The consuming skill, `supplier-quote-request`, hard stops on a revision mismatch between the document library and the ERP item master. Sending a supplier the wrong revision is the classic and expensive error that the skill exists to prevent. A flag that carries no revision cannot clear that check, so it blocks instead of degrading, which would mean proceeding with a stated limitation. The flag needs the value supplied, as in the contract's example:

```yaml
part_number: PN-4471-B
part_revision: "B"
```